Model and effort are explored early in one kind of Claude cost work and the model is left for last in another, and the difference is deliberate. Early exploration makes sense when a developer can detect the outcome, such as a stronger model at lower effort proving to be the cheaper model × effort cell (one pairing of model and effort level). The tool that makes this detection possible is an eval, a measure of the app's quality.